**The working folder for data room diligence**

The working folder in Claude Cowork holds the files that guide a diligence run. Put the diligence request list and the summary template in one folder on your machine, then choose Add folder in the Claude desktop app and select it. Save it as a project so that the request list, instructions, and memory stay attached as new documents land. Claude reads from the connected data room and writes the index and summary back to this folder.